Claude can be on in a Slack channel even when the channel stores no `enabled` value, because Claude Tag settings are inherited and Claude is on when no level sets `enabled`. That matters for removal through Terraform. Check `settings.enabled` on the channel's data source, using `include_inherited = true`, and if Claude is on, apply `enabled = false` before removing the channel. Skip that step and the API's refusal carries the code `slack_channel_enabled`. The Claude Tag API is in beta for Claude Enterprise organizations only.